Claude's voice mode came with four suggestions from Anthropic in its July 23, 2026 announcement. A user can practice for an important conversation and ask Claude for feedback on communication style, or talk through a client pitch and ask Claude to find gaps in the logic. The other two are brainstorming product roadmap ideas and having Claude validate them with competitive research, and asking Claude to help evaluate a few different hypotheses for why the user's last video went viral.